**Note to a teammate building the chat panel**

You asked whether the panel can just render `text` blocks while our async tools run on the Claude API. It can't count on them.

Picture two async calls, a lint job and a test job. Lint finishes, Claude writes up the warnings, and then it calls `wait`, its tool for waiting on results, because the tests are still going. That write-up is text placed before a tool call. On some models such text, including text ahead of `wait`, can come back as a `thinking` block, and with those models' default `thinking.display` the block has nothing in it. The panel would show silence.

The remedy has two parts. Declare a tool that sends the user a message, and put it in `tools` on the very first request, just as we do with the wait tool. Then tell Claude in the system prompt to use that tool for such reports and to reply in ordinary text when no call is running.

For a starting point, borrow the sample send-to-user tool from the Prompting Claude Fable 5 guide. Despite where it appears, it isn't tied to that model. If we run Claude Opus 5.5 or Claude Sonnet 5.5, their prompting guides discuss user-facing progress updates.

Please don't promise users that every report will appear. The tool and the recommended text for answering a wait call both raise the odds that we get Claude's reply or report, but Claude can still write text and go on to call `wait`. That recommended text also helps less on Claude Fable 5 than on the other models.